To see what a coordinator agent in Claude Managed Agents may spawn as session threads, a Terraform user reads a list with two kinds of entry. One kind names an advisor model by its id, held in the string `model` under `advisor`. The other kind names an agent through a string `id` and a numeric `version` under `agent`. That list is `multiagent.coordinator.agents`, which the `anthropic_beta_agent` data source of the Anthropic Terraform provider exposes as read-only data.